A help bot for a board game publisher sends the same long rulebook to Claude with every player question. The developer wants to lower the cost of that repetition and have things ready before a launch-day rush.

Prompt caching on the Claude API is the match. It is controlled with `cache_control`, offers cache durations and brings pricing benefits. It also supports pre-warming, which is worth examining for the launch.

Three pitfalls deserve attention. Pre-warming rejects certain things. Some changes to a request invalidate the cache. The timing of concurrent requests matters too, which is relevant when many players ask at once. Usage of `cache_control`, the durations, these pitfalls and implementation examples are at:

```
https://platform.claude.com/docs/en/build-with-claude/prompt-caching.md
```

If a request still misses the cache, the cache diagnostics feature helps find the reason.